# Briefing: How the Claude Platform Supports Agent Builders

**Positioning.** Anthropic pitches the Claude Platform to those building frontier agents. It names four components designed to work together: frontier models, harnesses, context management and infrastructure.

**Models and access.** The lineup consists of Fable 5.1, Opus 5.5, Sonnet 5.5 and Haiku 5.5. Developers who want full control and customization reach Claude's frontier models through the Messages API. With it, Claude can interact with hundreds of external tools and APIs (tool use), run Python, analyze data and create visualizations in API calls (code execution), and return responses that conform to the developer's JSON schema (structured outputs).

**Context management.** The context window reaches up to 1 million tokens, which Anthropic ties to more comprehensive and data-intensive use cases. Two features manage that space automatically. Compaction summarizes older context when token limits approach, and context editing clears tool calls and results.

**Infrastructure and harness.** For building and deploying long-running agents at scale, Anthropic makes three claims:

- *Security by design.* Credentials stay out of the sandbox, encryption is built in, and state persists automatically.
- *Observable end to end.* Session tracing records what every agent did and why, and built-in analytics are there to improve agent performance.
- *Built for Claude.* The underlying harness is optimized for Claude. In Anthropic's words, "As the model improves, your agents improve with it."